A game studio has tuned two agents for its build tooling, a code reviewer and a test writer. The studio wants a lead agent that delegates to those two and to copies of itself, without inventing other helpers.

Claude Managed Agents (beta) expresses this in the coordinator's `multiagent` block: list the permitted agents in `predefined_agents` and disable `inline_agents`, the option for agents the coordinator defines itself. Workflow runs, which handle many-piece jobs, get the same restriction. In Python:

```python
orchestrator = client.beta.agents.create(
    name="Engineering lead",
    model="claude-opus-5-6",
    system="Delegate code review to the reviewer and test writing to the test agent. For a change across many files, start a workflow run that reviews them in parallel.",
    tools=[{"type": "agent_toolset_20260401"}],
    multiagent={
        "type": "multiagent_20261001",
        "subagents": {
            "type": "enabled",
            "predefined_agents": [
                reviewer.id,
                {"type": "agent", "id": test_writer.id, "version": 4},
                {"type": "self"},
            ],
            "inline_agents": {"type": "disabled"},
        },
        "workflows": {"type": "enabled", "predefined_agents": [reviewer.id],
                      "inline_agents": {"type": "disabled"}},
    },
)
```

Runs here use the reviewer too. This block type is unavailable on Amazon Bedrock, which takes only the `coordinator` type.